**Q: Half of how our system works exists only in two senior engineers' heads, and our README is ancient. Is there a name for this in Anthropic's tech-debt skill, and what does it say the cost is?**

Both problems are documentation debt. The tech-debt skill in Anthropic's Engineering plugin, published in the knowledge-work-plugins repository, gives three examples for that category: missing runbooks, outdated READMEs and tribal knowledge. Tribal knowledge is the term for what those two engineers know but have not written down, and a runbook is a written procedure for operating a system. The risk that the skill associates with documentation debt is onboarding pain. It is one of six categories that the skill uses for technical debt.